Twenty items per page is the default page size when an eligible Claude Enterprise organization lists a project tag key's values with List Project Tag Values, a beta endpoint of the Claude Admin API. The page size can be lowered to `1` or raised to `100`, and those are the minimum and maximum. The optional query parameter that changes it from the default of `20` is `limit`:

```
?limit=50
```